`content` can sit next to `status: "running"` in a `tool_result` block on the Messages API. Such a block is a running result, the answer that leaves a custom tool call open under async tools (Claude Opus 4.8 and newer models). The status keeps the call open, and the `content` text tells Claude what the application started. The tool's outcome follows later, in another `tool_result` block for the same call.

```json
{ "type": "tool_result", "tool_use_id": "toolu_01", "content": "Started job 12. The tests are still running.", "status": "running" }
```